**Configuration knobs for compaction and clearing in the Claude API**

Compaction (summarizing the conversation) and tool-result clearing (dropping old tool results) each have configuration knobs in the Claude API, including trigger thresholds, custom instructions and which tools to exclude. Default behavior is a starting point. The right production settings depend on what the agent does and on its specific context-growth pattern. This Python example shows a compaction trigger with a demonstration value, taken from a Claude Cookbook run that passed the betas `context-management-2025-06-27` and `compact-2026-01-12`:

```python
context_management={
    "edits": [
        {
            "type": "compact_20260112",
            "trigger": {"type": "input_tokens", "value": 180_000},
        },
    ],
}
```